# Briefing: the layout of the Claude for Manufacturing morning report page

The daily-production-report skill in the Claude for Manufacturing plugin (a reference implementation in anthropics/claude-plugins-official) produces an HTML page that puts what the meeting acts on at the top and keeps the evidence underneath. It has six parts in a fixed order: safety blocks, freshness banner, headline figures, today's actions, floor view, and the detail tables, which can be collapsed but are never removed.

**Safety and freshness.** The title names only the site and production day, as in *"Fairview: morning report, 31 Aug"*. Directly under it come the lockout lines, always first, then any safety-flagged breakdown diagnosis record, then a section headed exactly "Blocked — safety status unknown", listing diagnosis records held out of the rankings. The freshness banner is required and follows immediately, never as a footnote. It states the shifts the day actually holds; a day with fewer shifts than usual says so and is not a complete plant day.

**Headline figures.** These are good output against plan, total output beside good when the two differ, OEE (overall equipment effectiveness) with its three components of availability, performance and quality, downtime minutes, and scrap at standard cost, which is an estimate. Each caveat sits on the figure it qualifies.

**Today's actions.** Every exception that needs someone gets a row with the issue, its impact, the next step, the owner role and a type. A decision is waiting on an approval, an investigation is something to find out first, and an observation needs no action today. The owner role is the one the source data names, otherwise *"suggested: <role>"*, and never a person's name the data does not hold. When nothing is waiting, the page says *"No decisions waiting today."*